**`/triage-nda` in Anthropic's Legal Productivity Plugin**

`/triage-nda` is the NDA pre-screening command of the Legal Productivity Plugin, which Anthropic hosts in the anthropics/knowledge-work-plugins GitHub repository. It takes an incoming non-disclosure agreement (NDA), either pasted in or uploaded, and rapidly checks it against standard criteria.

```
/triage-nda
```

Each NDA receives one of three classifications. GREEN means standard approval, and the agreement is routed for signature. YELLOW means counsel should review specific issues. RED means the NDA has significant issues and needs full counsel review. The plugin assists with legal workflows but does not provide legal advice.